**Keeping the authorization token out of the message history**

When an MCP connector server joins a Claude Messages API conversation partway through (a beta feature), its address and credentials don't go into any message. They are listed at request level in `mcp_servers`:

```python
mcp_servers=[{"type": "url", "url": "https://mcp.example.com/calendar",
              "name": "calendar", "authorization_token": "YOUR_TOKEN"}]
```

Such requests keep the connector's data retention terms. The system message appended to the history merely refers to the server as `"calendar"`, using `mcp_server_name` in the definition inside its `tool_addition` block.